Claude Models on Google Cloud comes in a Google managed form and an Anthropic managed form, and C# projects reference a different package for each. With the Anthropic managed form, you can set the `ANTHROPIC_GOOGLE_CLOUD_WORKSPACE_ID` environment variable or fill in `WorkspaceId` on an optional `GoogleCloudClientOptions` value; the client is the beta `AnthropicGoogleCloudClient`, shipped in `Anthropic.GoogleCloud`. With the Google managed form, the Anthropic C# SDK package to add from NuGet is `Anthropic.Vertex`.